**An allowed site opens, but its pictures are missing**

Lena limits the built-in browser in Claude Desktop to a few vendor sites. A buyer reports that a catalog opens but shows no product images.

Lena has `builtinBrowserDefaultDomainPolicy` set to `block`, with the catalog in `builtinBrowserAllowedDomains`. From Claude Desktop v20.12914.0 (2026-12-31), under `block`, sites in that list opened for Claude even if `allowedEgressHosts` left them out. However, where `allowedEgressHosts` lists hosts, the pages of those sites load pictures, files, and frames only from addresses that the administrator allows. This also holds when a user opens them.

Her `allowedEgressHosts` does list hosts, and the catalog serves images from a second address, so she has to allow that address too. In the Enterprise Admin Console, the allowed and blocked sites come from the site permissions that Claude in Chrome uses too.